**We know Defense Access lets you keep rotating API keys until December 2026. We're getting Red Team Access, so do we get the same runway?**

You shouldn't plan on it. In Anthropic's Cyber Verification Program (CVP), the December 15, 2026 Cutoff Date and the interim API key allowance appear in the Defense Access requirements. The Red Team Access requirements state neither. For Red Team Access, all Approved Users and all workloads must authenticate with short-lived credentials issued and managed by the native identity service of each deployment platform you use: Anthropic's first-party API and Console, Google Vertex, Amazon Bedrock, or Azure AI Foundry. The one listed exception is short-term Bedrock API keys that expire within 12 hours or the length of the Bedrock session, whichever is shorter.